The status of a Claude Managed Agents session changes, and your server should hear about it. Claude Managed Agents can send a notification to your HTTPS endpoint for that change, and it can do the same for other events that happen in your Managed Agents resources. Notifications of this kind, sent to an endpoint you operate, are called webhooks.